**Turn-scoped system messages accept text only**

A turn-scoped system message in the Claude Messages API is a `role: "system"` message with `clear_at: "next_user_message"`, available in beta under the header `mid-conversation-system-clear-at-2026-08-21`. Its `content` is either a string or one or more `text` blocks:

```json
{
  "role": "system",
  "clear_at": "next_user_message",
  "content": "The shell exited with status 137."
}
```

Adding a `tool_addition` block, a `tool_removal` block or `output_config` to such a message returns a 400 error. Send those in a separate `role: "system"` message that has no `clear_at` field.